Anthropic's knowledge-work engineering plugin is built so that every command and skill works standalone, without any integrations. In that mode the user supplies the context by pasting code, describing the system or uploading files. Adding MCP connectors, which link the plugin to tools such as source control or monitoring, is what Anthropic calls getting "supercharged". Code review, for instance, can then pull PRs (pull requests) automatically.